Prompt caching, which reduces costs for repeated context, and the Batch API, which suits tasks that are not time-sensitive, each carry a discount on the Claude API. The two discounts can be combined, and using both features together saves significantly compared to standard API calls. The price of a cache read depends on the model, so no single cache-read figure applies everywhere. Claude Managed Agents sessions are an exception: they have no batch mode, so the Batch API discount does not apply to them.